**Worked example: three questions, one upload**

A developer wants Claude Opus 5.6 (`claude-opus-5-6`) to answer three questions about `contract.pdf`, each in its own request. The Claude Files API suits the job because one upload can serve many Messages API calls, each naming the file by `file_id`. The code uses the Anthropic Python SDK 0.124.0 or later, where `client.files` needs no beta header.

```python
import anthropic

client = anthropic.Anthropic()

uploaded = client.files.upload(
    file=("contract.pdf", open("contract.pdf", "rb"), "application/pdf"),
)

questions = [
    "What are the key terms and conditions?",
    "What is the termination clause?",
    "Summarize the payment schedule.",
]

for question in questions:
    response = client.messages.create(
        model="claude-opus-5-6",
        max_tokens=16000,
        messages=[{
            "role": "user",
            "content": [
                {"type": "text", "text": question},
                {
                    "type": "document",
                    "source": {"type": "file", "file_id": uploaded.id},
                    "title": "Contract",
                    "citations": {"enabled": True}
                }
            ]
        }],
    )
    for block in response.content:
        if block.type == "text":
            print(block.text)
```

Each user message pairs a `text` block holding the question with a `document` block, the block type used for PDF and text files. Its `source` contains only the type `file` and the identifier from `uploaded.id`. The developer added two optional keys: `title` labels the document, and `citations` set to `{"enabled": True}` enables citations. Removing either key leaves a valid block.

As for cost, the upload is free, as listing or deleting files would be. The contract's content is billed as input tokens when messages use it, and here three messages do. Referencing by `file_id` saves the repeated uploads, and the input-token billing for the content still applies.